A production record reports output against production work order `WO-88213`, yet NetSuite holds no such work order. Three quite different things could lie behind this: an unauthorized job was run, someone deleted the work order afterwards, or the two exports were taken on different dates. When the key is well-formed and none of the normalization rungs (steps that reconcile how keys are written) yields a match, the `data-consolidate` skill in Anthropic's Claude for Manufacturing plugin classifies the row as Class 1, an orphan record.